An integrity check that compares a hash taken inside Claude's code execution container with the hash of the downloaded file will report a mismatch for signed media such as a JPEG or an MP3. Byte counts will disagree too, with the Files API download larger by a few kilobytes. On the Claude API this is expected for supported image, video, and audio formats. The extra data is the C2PA manifest, the signed Content Credential placed in the file's metadata.